**One replay got worse, another got better**

After a change that stops request code from trimming old tool results, a developer replays conversations against Claude Fable 5.2 on the Claude API to see whether preserved thinking still rejects `thinking` blocks because of edited history. One conversation looks worse than before. That alone is no reason to undo the change, just as a lone improvement would be no reason to retain it. The decision rests on all the replayed conversations taken together, a unit known as the slice.